# Delivery guarantees of OpenTelemetry export from the Claude API

The Claude API can emit a span for each model request and each tool use that it runs. It sends the spans to *destinations*, which are OTLP endpoints that an organization has registered with credentials. Two rules describe what a destination can expect.

The first rule is *at least once*: the same span can arrive more than one time. A receiver recognizes the copies by their trace ID and span ID and removes them on that basis. The second rule is *best effort*: a span can be lost before it is delivered, and the API has no way to send a lost span again.

Each delivery runs against a clock. For every request, the endpoint has 5 seconds to finish the TLS handshake and 5 seconds to send its response headers. The delivery as a whole, counting any resend, times out at 10 seconds.

Some failures earn another attempt. The API tries again later, a limited number of times, when the cause was a timeout, a connection failure, a TLS or DNS failure, an invalid address, or a response with status `408`, `429` or `5xx`. Any other failure is not retried.

Two situations make the API stop sending to a destination by disabling it: the endpoint answers with a `3xx` redirect, or every delivery fails for 24 hours. Spans meant for a disabled destination are dropped. Enabling the destination again restarts export, but the spans from the disabled period never arrive.